**Q: How do I allow and block domains for sandboxed commands in the TypeScript Agent SDK, and how airtight is the allow list?**

Use two fields of `SandboxNetworkConfig`, the `network` object inside the `sandbox` option. `allowedDomains` lists domain names that sandboxed processes can access without approval. `deniedDomains` lists the ones they cannot access, and it takes precedence over `allowedDomains`. Both default to `[]`.

```typescript
sandbox: {
  enabled: true,
  network: {
    allowedDomains: ["example.com"],
    deniedDomains: ["example.org"]
  }
}
```

The allow list has a known limit. The built-in sandbox proxy enforces `allowedDomains` by the requested hostname, and by default it doesn't terminate or inspect TLS traffic. Techniques such as domain fronting can therefore potentially bypass `allowedDomains`. These settings cover sandboxed Bash commands and do not restrict WebFetch.